**Curious about the internals: in what order does Claude Code put things in a request, and does the order matter?**

It matters for prompt caching. The cache matches from the start of a request (the prefix), so Claude Code places the content that seldom changes between turns at the front. There are three layers, in this sequence:

1. **System prompt:** core instructions and tool definitions.
2. **Project context:** CLAUDE.md, auto memory and unscoped rules.
3. **Conversation:** your messages, Claude's responses and tool results.

Because the stable layers lead and the conversation comes last, each new exchange is added at the end and the earlier content can still match the cache.